**Gusto `list_time_records`**

`list_time_records` is a Gusto tool that takes a period's start and end dates. The connector notes in Anthropic's small-business plugin say to read the response's `source` field before any other, since it determines what the response holds:

- `native` gives `shifts`
- `third_party` gives `timesheets`
- `none` gives neither

A company that has both kinds of tracking gets only the third-party records back. Clock times for contractors are null unless an admin entered them.